When something on Tumblr has to be corrected, clarified or announced to a community as a notice, a skill available for Claude can draft the post accurately, with transparent attribution, dates and next actions. That skill is included in the Claude marketplace plugin "Tumblr Posts Skills - Automations.app", a collection of 14 Agent Skills, where the listing names it tumblr-correction-review.